**Image blocks carry bytes, with no URL field**

The image block in a Claude Agent SDK custom tool result holds the image inline, encoded as base64 in its `data` field. It has no URL field. When the image lives at a web address, the tool's handler does three things before returning: fetch the URL, read the response bytes, and base64-encode them. This applies to Python `@tool` handlers and TypeScript `tool()` handlers.